The Batch API on Claude Platform processes requests at 50% off. Output quality is unchanged, and the price of the discount is latency: results arrive within 24 hours. It therefore suits work that can wait that long, and it counts as a free win, meaning a lever that cuts spend without touching quality.